**On a Mac, I assume the Office apps all share one Claude add-in history. Am I wrong?**

They don't share one. On macOS the Claude Office add-in's data lives in a per-app sandbox container, so each Office app has its own history. For Excel, the location is:

```
~/Library/Containers/com.microsoft.Excel/Data/Library/WebKit/WebsiteData/Default
```

Every subfolder there corresponds to one origin, which is the `scheme://host:port` a page is loaded from. The subfolders are named with a salted hash, so the names alone don't reveal the site. Open the plaintext `origin` file inside a subfolder to see which origin it holds.